Returning users of a wedding-planning assistant expect to see yesterday's conversation when they reopen the app. The developer connects to the Claude Managed Agents session's event stream and waits for the earlier exchange, but it never comes, so a home-made log of streamed events starts to look necessary.

The SSE (Server-Sent Events) stream at `GET /v1/sessions/{id}/events/stream` gives only live events from the moment of connection onward. The full history comes from the paginated list endpoint, `GET /v1/sessions/{id}/events`. In the Python SDK:

```python
history = client.beta.sessions.events.list(
    session_id=session_id,
)
for ev in history:
    print(ev.id)
```

A screen that needs both past and new activity opens the stream first, fetches this history, shows it, and then continues with streamed events, deduplicating the overlap by event ID.